Resumption tokens, which Resumable Messages (beta, Claude Platform) issues for continuing a stopped turn, work only for the organization and workspace that received them. An `available_on_other_model` token has one further binding, to the platform. Amazon Bedrock scopes tokens differently: on `bedrock-mantle` and `bedrock-runtime`, the AWS account stands in for the organization and the workspace.